**Keeping some tools always visible with Claude's tool search**

*I turned on tool search for my agent, and there are a few tools I want Claude to see all the time. Do I have to write `"defer_loading": False` on those so they don't get hidden?*

No, just leave the field out. With tool search, Claude looks up only the tools whose definitions include `"defer_loading": True`. Any tool without `defer_loading` is read by Claude in every request, so setting it to false is unnecessary. Your always-visible tools can keep their definitions exactly as they are. This is how you keep frequently used tools available without a lookup, and the suggested number to keep loaded is your 3 to 5 most-used tools.